Default effort is the value that the effort parameter takes on the Claude API when a request omits it. Effort steers how much a model with adaptive thinking decides to think. For four current models the defaults are:

- Claude Fable 5.2: `high`
- Claude Opus 5.6: `medium`
- Claude Sonnet 5.6: `medium`
- Claude Haiku 5.5: `medium`

When a Claude model has no default effort value listed, it does not support the effort parameter at all.